Picture a short-answer endpoint with a tight output cap that starts returning responses with no text after it switches to Claude Haiku 5.5. A likely cause is that the model's thinking consumed the cap, since thinking and text draw on the same Messages API limit. Raising the limit or picking a lower `output_config.effort` level, which reduces how much Claude Haiku 5.5 thinks, leaves space for the reply. The sign to look for in such a response is `stop_reason: "max_tokens"`, and the limit involved is `max_tokens`.